Join the pages, drop the page numbers, then squeeze the whitespace: Anthropic's Python example follows that order when cleaning a PDF for legal summarization with Claude. The page-number pattern looks for digits standing between newlines, and the later whitespace step turns those newlines into spaces. With `reader` as a `pypdf.PdfReader` object, the three steps are:

```python
text = "\n".join([page.extract_text() for page in reader.pages])
text = re.sub(r"\n\s*\d+\s*\n", "\n", text)
text = re.sub(r"\s+", " ", text)
```

These lines form the body of the function `get_llm_text(pdf_file)`, which returns the cleaned string.